**Worked example: checking a cell-counting conversion to ASM**

Suppose a cell counter's export has been converted to the Allotrope Simple Model (ASM), the JSON standard for lab instrument data. This walkthrough follows the ASM schema overview in the instrument-data-to-allotrope skill of Anthropic's bio-research plugin.

*Finding the schema.* Paths under `json-schemas/adm/` in the official ASM repository run from a technique folder to `REC/<year>/<month>/` to `<technique>.schema.json`. For cell counting that gives `cell-counting/REC/2024/09/cell-counting.schema.json`. Had the data come from a UV-Vis instrument or a plate reader, the paths would be `spectrophotometry/REC/2024/06/spectrophotometry.schema.json` and `plate-reader/REC/2024/06/plate-reader.schema.json`.

*Checking units.* The counter wrote its density unit as "cells/mL". The allotropy library normalizes the differing unit formats that instruments use, so the ASM output reads "(cell/mL)". Viability, written as "%", keeps that unit, just as "nm" would be left alone.

```json
{ "viable-cell-density": {"value": 2.5e6, "unit": "(cell/mL)"} }
```

*Measuring completeness.* Instrument exports do not all contain every ASM field, so the overview says to report completeness and offers this function:

```python
def report_completeness(asm, expected_fields):
    found = set(extract_all_fields(asm))
    missing = expected_fields - found
    return len(found) / len(expected_fields) * 100
```

Take as the expected set the five key cell-counting fields: `viable-cell-density`, `viability`, `total-cell-count`, `dead-cell-count` and `cell-diameter-distribution-datum`. If `extract_all_fields(asm)` yields only the first three, `missing` holds `dead-cell-count` and `cell-diameter-distribution-datum`, and the function returns 3 / 5 * 100, or 60 percent. The `missing` set is computed but is not part of the returned value.